# Reference: token figures for Claude Haiku 4.5 and Claude Haiku 5.5

| Quantity | Claude Haiku 4.5 | Claude Haiku 5.5 |
| --- | --- | --- |
| Context window | 200k tokens | 1M tokens |
| Maximum output | 64k tokens | 128k tokens |
| Minimum cacheable prompt | 4,096 tokens | 512 tokens |
| Earlier thinking blocks kept in context | Latest turn only | All earlier assistant turns |

**The two columns use different tokenizers.** A tokenizer splits text into the tokens that are counted and billed. Claude Haiku 5.5 shares the newer tokenizer of Claude 4.7 and later models, which turns identical text into approximately 30 percent more tokens than Claude Haiku 4.5 counted. Prompts need recounting, and `max_tokens` values and cost estimates need another look.

**The larger window has a price condition.** No code change is required to get the 1M token context window or the 128k output ceiling, but long prompts on Claude Haiku 5.5 are billed at higher prices under long context pricing.

**The caching threshold dropped.** A prompt whose length falls between 512 and 4,096 tokens and that sets `cache_control` is cached on Claude Haiku 5.5. The same length was below the minimum on Claude Haiku 4.5.

**Retained thinking is input.** Thinking blocks hold the model's reasoning from a turn. Claude Haiku 5.5 keeps the ones from every earlier assistant turn and counts them as input tokens. A multi-turn conversation therefore grows by more than the tokenizer difference accounts for. Thinking block clearing is the feature that removes the older blocks.